**Walk me through one pause-and-continue cycle for Claude compaction?**

*Python, `pause_after_compaction` on, Claude Opus 5.6.*

With threshold compaction (beta) in the Messages API, a successful pause returns stop reason `compaction` and only the `compaction` block, which holds the summary. Claude's reply takes a second request: append the content as an assistant message, then call again with the edit.

```python
messages.append({"role": "assistant", "content": response.content})
response = client.beta.messages.create(
    betas=["compact-2026-01-12"],
    model="claude-opus-5-6",
    max_tokens=16000,
    messages=messages,
    context_management={"edits": [{"type": "compact_20260112"}]},
)
```

Two cases need care before you append. The API pauses even when it writes no summary, and the block's `content` is then `None`, so keep your original messages. If safeguards blocked the summary, the stop reason is `refusal` rather than `compaction`, and the original messages must be kept there too.